Some agent work repeats on a calendar: the same scan every Friday, for instance. In Claude Managed Agents (beta), the agent can begin those sessions on its own, with a cron expression setting the cadence. The object that does this is called a scheduled deployment. Creating one, managing it, and reviewing its run history all happen through the Claude API's Deployments API.